**Why one field is empty for most members**

Fatima audits spending controls at a software vendor. She wants to know which people have had their cap lifted automatically, and she notices that the relevant field is empty in most of the rows she has collected.

The field is `auto_raise` in a `BetaSpendSummary`, the per-member row that appears in `spend_summary` when the Claude API's beta organization API denies a spend limit increase request. It belongs to the limit identified by `spend_limit_id`. Two conditions must both hold for it to have a value: `source` is the member's own per-user limit, with type `user`, and that limit has an automatic raise. Otherwise it is `null`. A populated value looks like this:

```json
"auto_raise": {
  "expires_at": "2019-12-27T18:11:19.117Z",
  "reverts_to": { "amount": "50000", "type": "amount" },
  "spend_limit_increase_request_id": "spend_limit_increase_request_id"
}
```